**Worked Example: A Bug's Path Through Canopy as Specified**

This example follows one bug through the screens defined in the Canopy build plan, `prompts/canopy/BUILD_PLAN.md`. The plan describes a JIRA-like app and lives in anthropics/riv2025-long-horizon-coding-agent-demo, an Anthropic repository built for the AWS re:Invent 2025 demo and now archived.

**Creation.** A developer opens the create-issue modal, which is 500px wide. The type dropdown offers Story, Bug, Task and Sub-task, and she picks Bug. The summary field is focused automatically and is required, so leaving it empty would produce an inline error. She keeps the priority at its default, Medium, leaves "Create another" unchecked and submits with Cmd+Enter.

**Scheduling.** With no sprint chosen, the bug is unscheduled and belongs in the Backlog section of the backlog view. She drags it upward to prioritize it, then drags it into one of the collapsible sections at the top, where active and future sprints are listed. That section displays the sprint's inline-editable name, date range, issue count and story points (estimation units) as "X of Y" completed, together with "Start Sprint" / "Complete Sprint" actions.

**Tracking.** On the Kanban board, her team uses the default columns "To Do", "In Progress", "In Review" and "Done", although columns can be configured per board. The board scrolls horizontally, and its columns are fixed at 300px with 16px gaps.

**Breaking it down.** Because the issue is a Bug, its detail panel contains an inline sub-task list, as it would for a Story or Task. She uses the "Add sub-task" input and ticks checkboxes as pieces are completed. An Epic's panel would instead have a child issues section listing linked stories, tasks and bugs, with a progress bar and a "Link issue" button.